Before an Android app injects anything into the page that hosts Zoom Virtual Agent, it has two things to prepare. It needs an intent holding the URL along with policy flags, and it then needs a WebView configured with `JavaScriptEnabled`, to which multi-window support may optionally be added. These are the first and second of seven steps in the Android WebView lifecycle set out by the virtual-agent skill of the Zoom plugin for Claude.